Transcripts and surveys from Zoom Virtual Agent (ZVA) are each retrieved through their own endpoint in the Report group of the Zoom Virtual Agent API. For transcripts the request is the first line below, and for surveys it is the second:

```
GET /virtual_agent/report/transcripts
GET /virtual_agent/report/surveys
```

In the endpoint inventory of the Zoom plugin for Claude, the transcript call is identified as `GetZVATranscripts` and the survey call as `GetZVASurveys`.